**Q: Is a memory store effectively frozen for a role once its direct write permissions are gone? The role still launches sessions on Claude Platform on AWS.**

No, a path through sessions stays open. These four AWS IAM actions cover every write route under `/v1/memory_stores`:

```text
aws-external-anthropic:CreateMemoryStore
aws-external-anthropic:UpdateMemoryStore
aws-external-anthropic:ArchiveMemoryStore
aws-external-anthropic:DeleteMemoryStore
```

Even with all four denied, a principal that holds `CreateSession` (the action for `POST /v1/sessions`) can attach a memory store to a session with `read_write` access. That access level is the default. The session's agent can then write to the store. Since your role launches sessions, it has this route, so count `CreateSession` when you list who can cause a store to change.